**`/ide` reports "No available IDEs detected" (Claude Code and JetBrains)**

The `/ide` command connects a Claude Code session to a JetBrains IDE, for example from an external terminal. If it answers "No available IDEs detected", verify that the Claude Code plugin is installed and enabled, then restart the IDE completely. If you expected Claude Code to connect automatically without typing `/ide`, check that you launched `claude` from the IDE's integrated terminal. On WSL2, NAT networking or Windows Firewall is the usual cause.